**Q: After compacting in Claude Code I see "Referenced file" next to a filename. That means Claude still has the whole file loaded, right?**

It means the opposite. The `Referenced file` label with a file's name tells you that Claude has only that file's path, and the contents are not in context.

On Claude Code v2.1.345 or later, compaction hands Claude the paths of up to five of the most recently modified files among those it read or edited. The purpose is to let Claude read them again. The list tops out at five, so a session that touched many files will not have every path supplied this way.